Three needs lead an operator of self-hosted Claude Managed Agents to the same place: a limit on one task's model-request spending, a way to halt work running in the background, and a rule that agent-written code must stay inside a sandbox. All three point to dynamic workflows. This beta feature is on by default and runs agent-written scripts on the server as background workflow runs, so an operator with any of these needs should change how it is set up.